Every autumn, a university's course registration helper absorbs a flood of student questions. The IT group committed to Priority Tier while running Claude Opus 4.7, and its peak-week forecast counts on that commitment. An upgrade to Claude Opus 5.6 is scheduled for the summer.

The forecast has to be redone. According to the Claude Opus 5.6 migration checklist, a customer with a commitment should plan capacity without Priority Tier. The step is listed for moves from Claude Opus 4.8, 4.7, 4.6, 4.5 and 4.1, so Claude Opus 4.7 is covered.

In practice, the group sizes registration week on Claude Opus 5.6 with Priority Tier left out of the calculation. A related step applies to all starting models on the Claude API: move heavy traffic gradually. The group schedules that shift for the quiet weeks before registration opens.